About a quarter of the team's time went to actual development on the Cox Communications AI build once Claude Code had sped that work up. The larger share was spent enriching, validating and cleansing data, working on security gateways, and collaborating with the business on testing and buy-in. Accenture's Katherine Mohrig, lead for the Cox engagement, gave this breakdown in the June 29, 2026 Claude case study.